**Q: I pay for Claude Max and mostly use it through Claude Code. Since that's a developer tool, the commercial Controller/Processor explanation covers me, right?**

It doesn't. Anthropic classes Claude Free, Pro and Max as consumer products, and that classification still holds when an account on one of those plans uses Claude Code. The commercial products are offerings such as Claude for Work (Team or Enterprise plan) and the Anthropic API. Anthropic's explanation of the two roles, in which a Claude for Work customer is the "Controller" of its Users' data and Anthropic is the "Processor" acting on the customer's behalf, is written for commercial products only. Consumer products, including your Max account, are addressed separately in Anthropic's Privacy Center.